Mei inherits a customer-feedback tool from a developer who has left the company. It calls Claude through Google Cloud, but nobody wrote down how it was set up, and she needs to get it running on her own laptop.

Google Cloud offers Claude as two services, Anthropic managed and Google managed, and each is set up differently. These signs tell Mei that she has Claude Models on Google Cloud (Anthropic managed):

- The code uses the Python SDK client `AnthropicGoogleCloud`.
- The request URLs use the host `claude.googleapis.com`.
- She has the option labeled Anthropic managed on the Claude Platform page of the Google Cloud console.

She opens the repository and finds this line, which settles the question:

```python
from anthropic import AnthropicGoogleCloud
```

The Anthropic managed setup steps are the ones for her to follow.